**Q: Our computer use pipeline runs overnight with nobody watching. Can the prompt injection checks be switched off?**

Yes, you can opt out by contacting Anthropic support at https://support.claude.com/en/. The checks are classifiers that scan what Claude Platform's computer use tool returns, such as screenshots. On spotting a possible injected instruction, they steer the model to check whether it really came from you. That protection isn't ideal everywhere, and a use case with no human in the loop, like yours, is one example. The other precautions matter even while the classifiers are on: a dedicated virtual machine or container with minimal privileges, no access to sensitive data such as logins, an allowlist of domains, and human confirmation of consequential decisions.